**A quiet stream: keeping only the last message**

Sometimes only an agent's end result matters, and the intermediate progress can be ignored. For a Managed Agents session (beta API, Python SDK), iterate over the events, remember the text of the most recent non-empty `agent.message`, skip every other type, and leave the loop once `session.status_idle` arrives. The events come from `client.beta.sessions.events.stream`.

```python
final_text = ""
with client.beta.sessions.events.stream(session.id, betas=BETAS) as stream:
    for ev in stream:
        if ev.type == "agent.message":
            text = "".join(b.text for b in ev.content or [] if b.type == "text").strip()
            if text:
                final_text = text
        elif ev.type == "session.status_idle":
            break
print(final_text)
```